Once a developer holds the ID of a Claude Managed Agents (beta) memory store, meaning persistent memory scoped to a workspace, reading, editing and removing that store all go to the path below. Fetching its details is a `GET`, named GetMemoryStore. Editing it is a `POST`, named UpdateMemoryStore. Removing it is a `DELETE`, named DeleteMemoryStore. Archiving is a separate operation on the `/archive` subpath. The `anthropic-beta` header on these requests is `agent-memory-2026-07-22`.

```http
/v1/memory_stores/{memory_store_id}
```